If a directory connector can be enabled neither through the Admin API nor in claude.ai, sending an owner to the settings will not help, and the waiting members should be answered by denying the request. A Claude Enterprise organization that has no Connector for the listing learns of this situation when the beta Approve Connector Request endpoint returns `400` with the code `connector_unavailable`.